# How to add a terminal approval prompt with the Python Claude Agent SDK

These steps let a person approve or reject Claude's tool calls from a terminal. The `can_use_tool` option is how a Python application receives Claude's approval requests and clarifying questions and returns the user's decision.

**1. Import the types.** `ClaudeAgentOptions` comes from `claude_agent_sdk`. `PermissionResultAllow`, `PermissionResultDeny` and `ToolPermissionContext` come from `claude_agent_sdk.types`.

**2. Write an async callback** that takes the tool name, the input data and the context, and show the user what Claude wants to run. A `Bash` call's input has the fields `command`, `description` and `timeout`.

**3. Return a result and register the callback.**

```python
from claude_agent_sdk import ClaudeAgentOptions
from claude_agent_sdk.types import (
    PermissionResultAllow,
    PermissionResultDeny,
    ToolPermissionContext,
)


async def handle_tool_request(
    tool_name: str, input_data: dict, context: ToolPermissionContext
) -> PermissionResultAllow | PermissionResultDeny:
    print(f"\nTool: {tool_name}")
    if tool_name == "Bash":
        print(f"Command: {input_data.get('command')}")
    else:
        print(f"Input: {input_data}")

    if input("Allow this action? (y/n): ").lower() == "y":
        return PermissionResultAllow(updated_input=input_data)
    return PermissionResultDeny(message="User denied this action")


options = ClaudeAgentOptions(can_use_tool=handle_tool_request)
```

`PermissionResultAllow` runs the tool with whatever is in `updated_input`, either the original input or a modified version. `PermissionResultDeny` stops the tool from executing, and Claude sees the `message`. In this code, any answer other than `y` or `Y` counts as a denial.

**4. Check the SDK version.** Releases before 0.2.140 need one more piece: a `PreToolUse` hook that returns `{"continue_": True}`. That hook keeps the input stream open for `can_use_tool`, and it is registered in addition to the callback.